**Q: Can someone give me a curl one-liner to look at a Claude Tag Bundle's allow/block rule?**

That rule is a Bundle Domain, and the Claude API's beta Get Bundle Domain endpoint returns it. Set three shell variables first: `BUNDLE_ID` for the Bundle's identifier (it starts with `capp_`), `DOMAIN_ID` for the Bundle Domain's identifier (it starts with `apr_`), and `ANTHROPIC_API_KEY` for your key. Then run:

```bash
curl https://api.anthropic.com/v1/organizations/claude_tag/bundles/$BUNDLE_ID/domains/$DOMAIN_ID \
    -H 'anthropic-version: 2026-10-21' \
    -H 'anthropic-beta: experimental-claude-tag-2026-10-21' \
    -H "Authorization: Bearer $ANTHROPIC_API_KEY"
```

A successful call answers with HTTP 200 and a JSON object whose `type` is `"bundle_domain"`.